# Sign-Off Form: Releasing C#, Java and Rust Services on Claude Platform on AWS

A release manager completes this form for each service that reaches Claude through Claude Platform on AWS (Anthropic-operated access over AWS infrastructure). Every question should be answered yes.

**C# services**

- Was the dependency added with `dotnet add package Anthropic.Aws`?
- Is the client created with `new AnthropicAwsClient()`? The class name has no dot in it, although the package name does.

**Java services**

- Does the build list `com.anthropic:anthropic-java-aws` alongside `anthropic-java`?
- Do the two artifacts carry the same version number?
- Does the code import the backend class and give it to the builder, as shown here?

```java
import com.anthropic.aws.backends.AwsBackend;

AnthropicOkHttpClient.builder().backend(AwsBackend.fromEnv()).build()
```

**Rust services**

- Was the crate added with its feature flag, `cargo add anthropic --features aws`?
- Does the client come from the environment helper in the `platforms::aws` module?

```rust
anthropic::platforms::aws::Client::from_env()?
```

**The host environment**

- Are `AWS_REGION` and `ANTHROPIC_AWS_WORKSPACE_ID` both present? The first names the AWS region, the second routes requests to the Claude workspace, and neither falls back to a default.

**Scripts that use the `ant` CLI**

- Has someone run `ant auth status` on the host and read the result? A quiet run of another command is not evidence, because `ant` raises no error over an absent workspace ID.
- Do the script authors know about the exception? The two variables send `ant` commands to Claude Platform on AWS, but `ant beta:worker` is left out of that rule.